List Connector Request Requesters is an endpoint of the Claude API's Connectors API, called as `GET /v1/organizations/connector_requests/{directory_connector_id}/requesters`. Given one directory connector (a listing in the connector directory), it returns the organization members who asked for that connector, with one entry per request and the newest request first. The Connectors API is in beta and serves Claude Enterprise organizations only. Claude Platform (Claude Console) organizations cannot use it, and neither can organizations that have HIPAA readiness enabled.